**Worked example: three channels, one `null`**

An administrator at a Claude Enterprise organization reads three Slack channels through the Claude Tag API (beta) with the query parameter `include_inherited` set to `true`, which returns the values that apply after inheritance. None of the three stores a reply mode, the setting for how Claude takes part in a channel. Each response therefore has `reply_mode` as `null` in `settings`, and its entry in `sources` is `{"type": "default"}`. The responses match on this point, yet Claude behaves differently in each channel.

*#design.* Nobody chose a mode in Slack, and nobody attached the channel to an on-call setup. Claude uses `automatic`: it reads the channel, replies when it can help, and can stop reading a quiet or busy channel on its own.

*#sales.* A teammate picked **Only when @-mentioned** in Slack before the channel was set up, and the choice wasn't stored. That mode still applies despite the `null`. A later read can return `{"type": "mention_only"}` in its place, with no write from the administrator in between.

*#incidents.* An engineer attached this channel to an on-call setup before Claude was first used there. It can start at `always_awake`, which acts like `automatic` except that Claude doesn't stop reading on its own. The engineer can pick another mode.

The administrator wants #design to be mention-only and sends Update Slack Channel this body:

```json
{"settings": {"reply_mode": {"type": "mention_only"}}}
```

The mode is now stored, though it isn't locked. If someone later chooses a different mode in Slack or claude.ai, their choice replaces it, even when Claude Tag read-only mode is in effect.